`minAnswerChars` is one of the two options of the next-steps plugin, which suggests next prompts after each turn. It sets a minimum answer length: when an answer is shorter than the value, the plugin skips suggestions for that turn. The default is `80`.

| Option | Default | What it does |
| --- | --- | --- |
| `minAnswerChars` | `80` | Skip suggestions after answers shorter than this |